Computer Use is the name Anthropic gives to a collection of tools for Claude. Together, those tools allow Claude to interact with a full desktop computer environment. It is a set of tools rather than a single one, and the desktop, including the applications on it, is what they let Claude work with. Anthropic also presents Computer Use as an example of an AI agent in action.